Before merging, a mobile developer scans only his branch's changes and is tempted to tell his team the whole app passed. The report from the Claude Security plugin for Claude Code would not support that claim. For a changes or commit scan, the report spec requires `CLAUDE-SECURITY-RESULTS.md` to say that the change was reviewed rather than the repository. It must also say that a flaw the change takes no part in is out of the review's scope and left to a scan of the codebase. Every entry of `coverage.preExisting` is listed as a candidate the verification panel judged real but predating the change. The report also gives `coverage.researchEffort`, which is the effort the researchers were asked for. That figure is asked, not measured, because the model's runtime may apply its own effort.